**Q: Almost all our sales run through Square at three shops. I assumed Claude would still take the profit figure for my quarterly estimate from my accounting books and only glance at Square. Have I got that right?**

Yes. In quarterly mode, the tax-season-organizer skill in Anthropic's Small Business plugin takes the profit and loss report (P&L) from the ledger, and Square's data is never substituted for it. Square's payments list gives gross card receipts for the period, which the skill uses only as a cross-check that the ledger's income line is not missing a location.

With three shops, one detail matters: the pull has to cover all locations. Calling Square's `ListPayments` without `location_id` returns only the main location.